**Renaming a destination through Google Cloud (Anthropic managed)**

To give an OpenTelemetry destination a new human-readable name on Google Cloud (Anthropic managed), put `display_name` (1 to 255 characters) in the JSON body. One field meets the minimum, whereas a bare `{}` does not:

```bash
curl https://claude.googleapis.com/v1/projects/$ANTHROPIC_GOOGLE_CLOUD_PROJECT/locations/global/claudeOrganization/invoke/v1/organizations/telemetry_destinations/$DESTINATION_ID \
    -H 'Content-Type: application/json' \
    -H 'anthropic-version: 2026-10-21' \
    -H "Authorization: Bearer $(gcloud auth application-default print-access-token)" \
    -d '{"display_name": "Staging collector"}'
```

The omitted fields keep their stored values here. This curl request calls the beta operation named Update a Telemetry Destination.